**Three clocks in the TypeScript Agent SDK**

An application built on the TypeScript Agent SDK (`@anthropic-ai/claude-agent-sdk`) runs Claude Code as a subprocess, and that subprocess uses separate timers for separate kinds of delay. Each timer is set by an environment variable and measured in milliseconds.

The first clock covers the wait for response headers. `API_TIMEOUT_MS` says how long each request attempt may go without them, and its default is `600000`. It governs the main loop and every subagent alike. Once the headers arrive, this variable has no further say, so it places no limit on how long a streaming response runs.

The second clock takes over at that point. The stream watchdog aborts a request whose headers have arrived but whose response body has stopped streaming. It is on by default for all providers, and `CLAUDE_ENABLE_STREAM_WATCHDOG=0` switches it off. Its companion variable, `CLAUDE_STREAM_IDLE_TIMEOUT_MS`, defaults to `300000`. That default is also the floor: the value is clamped to that minimum, so larger numbers take effect and smaller ones do not.

The third clock watches subagents. `CLAUDE_ASYNC_AGENT_STALL_TIMEOUT_MS` configures the stall watchdog, and its default depends on the second clock:

| Condition | Default stall timeout |
| :- | :- |
| Stream watchdog on | `CLAUDE_STREAM_IDLE_TIMEOUT_MS` plus 5 minutes |
| Stream watchdog off | `600000` |
| Claude Code before v2.1.257 | always `600000` |

With nothing changed, the first row works out to `300000` plus 5 minutes, which is `600000`. Raising the idle timeout to `420000` while the stream watchdog is on moves the stall default to `720000` on Claude Code v2.1.257 or later.